**Q: My plan was one big custom skill for Claude that covers our finance analysis, brand rules and everything else. Fewer things to manage, right?**

The Claude Cookbook advises the opposite. A custom skill, meaning a package of your organization's knowledge and workflows for Claude, should follow single responsibility: one area of expertise per skill, kept in a clearly named, single-purpose directory. Your example would split into something like this:

```
custom_skills/
├── financial_analyzer/
├── brand_guidelines/
```

When a task spans both areas, combine the skills instead of building a mega-skill. The Cookbook calls this skill composition, and its benefit is avoiding duplication: the brand rules live in one place and can be used alongside whichever other skill the task needs.